**Upgrading from a shell with tight file permissions**

Some operators work with a umask more restrictive than `022`. Preparing a Docker Compose upgrade of self-hosted Claude Managed Agents under such a setting prevents the new stack from starting. The location of the files matters too: a temporary folder is the wrong home for the new archive, since the upgraded stack will run from wherever it is placed. Choose a permanent directory, and relax a stricter setting by running `umask 022`.